A general figure for tokenizer change may not match your own prompts, because the increase depends on content. A direct test gives a number for your workload: take a representative request, count it with the Claude model you run today, count it again unchanged with the model you plan to adopt, and set the two `input_tokens` results side by side. This works because Claude's token counting endpoint (`messages/count_tokens`) applies the tokenizer of the `model` value it receives.